A task list that spans several difficulty levels can be rebuilt for tau2-bench's airline domain by using pass counts as the measure of difficulty. All 50 tasks are run a few times on Haiku with thinking turned off, each task is bucketed by its number of passes, and the new list is drawn from across those buckets. In the workshop's cell list, Haiku is `claude-haiku-4-5`. This is the regeneration procedure in the eval-audit-and-sweep skill of Anthropic's Picking the Right Model workshop, for use when the user asks for a new list.